**My validator assumes every server tool call arrives with its result. Safe?**

*I check each Claude API response, and I throw if a `server_tool_use` block has no matching result block beside it. Server tools run on Claude's side, so they should always be finished, right?*

That check will reject valid responses. A single response can hold a client `tool_use` block, meaning a call that your own code must run, along with a `server_tool_use` block that has no result block. The server call simply isn't complete yet, and its result block comes in a later response.

Treat it as pending. Run your client tools, reply with a user message holding only their `tool_result` blocks, and send the same `tools` array again.